**Where the secure sign-in form appears in Claude Desktop on third-party (3P)**

The secure sign-in form, where a user types a password or one-time code that Claude Desktop on third-party (3P) then enters on a site, has limits on where it shows up. It needs version 20.3155.0 or later on macOS or Windows, and some sites don't get it. Where the configuration key `projectCoordinatorEnabled` is `true`, tasks that belong to a project don't show the form either. In any case where the form is missing, the user signs in on the site itself in the **Browser** pane.